A slow reply, a non-200 status, a bad body and a disallowed host all push Claude Enterprise Inference hooks toward tripping the circuit breaker, which halts enforcement, unless shadow mode (verdicts without blocking) is active. If your AI security server misses the configured timeout, the error is `DlpWebhookTimeoutError`. Answering with a redirect or any other status besides 200 gives `DlpWebhookStatusError`. Returning 200 with an invalid verdict or more than 64 KiB gives `DlpWebhookResponseError`. An endpoint URL whose host is a private or internal IP address, an IPv6 address or `localhost` gives `DlpWebhookDisallowedAddressError`. All four carry the `webhook_error` category.